# Setting up a Cargo project for the Claude API

A hobbyist is starting a command-line flashcard generator in Rust. He has an empty Cargo project and wants to know what to add before the tool can send its first request to Claude.

He needs two dependencies: the Anthropic Rust SDK, which is in beta, and Tokio, the async runtime that is installed alongside it. The SDK's crate is named `anthropic`, and Tokio is added with the `macros` and `rt-multi-thread` features:

```bash
cargo add anthropic
cargo add tokio --features macros,rt-multi-thread
```

The toolchain matters too. The Anthropic Rust SDK requires Rust 1.94.1 or later, so if his laptop still has an older compiler, he has to update it first. Anthropic writes its Rust code samples for the latest stable version of the language.